Pressing Tab four times takes a single call in Claude's `computer_toolset_20260801` toolset: the input `{"text": "Tab", "repeat": 4}` on the member tool named `key`. Looking closely at the rectangle from (100, 200) to (400, 350), at full resolution, is another single call, with the input `{"region": [100, 200, 400, 350]}` on the member named `zoom`. Both reach your application as `tool_use` blocks carrying `"toolset_name": "computer"`.